`fetch_device_logs` is at the center of the one verdict in the anthropics/single-agent-loop-kit support-desk example that the answer key says has a fair alternative. The `diagnostics` subagent is marked `as-tool` because of its large log read. If `fetch_device_logs` returned only the ERR lines, that big read would disappear and `diagnostics` would be a `fold`. The key credits an audit that raises this as an open question with having done well. The example stays with `as-tool` so that this path is covered too.